Claude Tag conversations in Slack and requests made with API keys have something in common for Inference hooks: neither has an organization member behind it. In a Claude Enterprise organization, such requests aren't sent to the AI security server for an allow or deny verdict under one role-scoping choice. That choice is found under **Who is inspected**, with **Limit by role** on and **Inspect** set to **Only selected roles**.